Omar writes a Node service for a startup whose on-call bot reads Slack, opens GitHub issues and updates Jira tickets. The bot has many tools, and he'd like it to know those three areas are covered before it starts searching.

He is using the TypeScript Claude Agent SDK with tool search, which loads tool definitions on demand rather than upfront. A category hint belongs in the `systemPrompt` option of `query()`, set to the `claude_code` preset with his sentence in `append`:

```typescript
query({
  prompt: "File a ticket for last night's outage",
  options: {
    systemPrompt: {
      type: "preset",
      preset: "claude_code",
      append: "You can search for tools to interact with Slack, GitHub, and Jira."
    }
  }
})
```

Because he uses `append`, the sentence is added to the preset's prompt rather than replacing it, and the agent learns what kinds of tools it can search for.